`oauth_scope=workspace:developer` and `token_lifetime_seconds=600` are the values the Claude Console's Connect workload wizard prefills for a new federation rule in Workload Identity Federation. Both are editable, so change them when the workload calls for another scope or lifetime. The wizard's 600 seconds is not the API default: a request that creates a rule and leaves out `token_lifetime_seconds` gets 3,600 seconds. The starting lifetime thus depends on how the rule is created.